**Starting resources for Claude Cowork research**

A starting resource is the document that Claude Cowork reads first before searching connected tools, and a project tracker or kickoff doc works well. Claude can pull search terms from what it reads, so a document naming people, channels and files gives it more threads to follow. Once the tools are connected, the user tells Claude to work outward: "Follow each person across their channels, emails, and documents they reference. Check data against other sources."